**Choosing a secret store for the MCP Inspector**

When the MCP Inspector (v2) cannot reach an OS keychain, it automatically stores credentials in a `secrets.json` file that is plaintext unless you supply a key. That file store is meant for machines with no keychain, is weaker than one, and counts as a moderate risk even when encrypted. Compare the threats before accepting it.

| Threat | Plaintext, mode `0600` | Encrypted |
| - | - | - |
| A copy leaks on its own (backup, snapshot, commit) | Exposed | Protected, if the key is high-entropy and did not leak too |
| Root, or the `docker` group on a container host | Exposed | Exposed |
| Code running as your user | Exposed | Exposed |

The plaintext file keeps out only other non-root users, and only while the mode holds. A synced home directory exposes it, and so do the stdio servers that the Inspector starts, which run as you. The encrypted form uses AES-256-GCM, with the key stretched by scrypt against a per-write random salt. Anyone who can read the key defeats it, and root or the `docker` group can read the file, the key, or process memory holding decrypted values.

**If your concern is a leaked copy of the file,** encrypt it with a generated key in `MCP_INSPECTOR_SECRET_KEY_FILE`. An attacker then needs the file and the key together, so encryption buys nothing when both sit in the same backup, volume or repository.

**If that remaining exposure to root or the Inspector's own user is unacceptable,** leave the file store. Either restore a keychain (install libsecret and run a Secret Service such as `gnome-keyring`, or work inside a desktop session), or set `MCP_INSPECTOR_SECRET_STORE=memory` and re-enter secrets each session.